`delivery_health.traces` is the part of a Claude API telemetry destination (an OpenTelemetry export target) that holds the most recent delivery results. It has three fields: `last_error`, `last_error_at` and `last_success_at`. The beta endpoint `GET /v1/organizations/telemetry_destinations/{destination_id}` returns it, as in this example with placeholder values:

```json
"delivery_health": {
  "traces": {
    "last_error": "last_error",
    "last_error_at": "2019-12-27T18:11:19.117Z",
    "last_success_at": "2019-12-27T18:11:19.117Z"
  }
}
```